**Q: I've assumed that going through Claude Platform on AWS means waiting a while for new model features. Do customers say that?**

One customer quoted on Anthropic's "Claude on AWS" page reported the opposite. Avinash Vishwakarma, a Chief Architect, said: "Claude Platform on AWS gives us the canonical Anthropic API with AWS as the access layer, so we get full feature parity and day-one access to new model capabilities." That statement reflects his company's experience with Claude Platform on AWS, the option for accessing the full Claude Platform with AWS-native authentication and billing. Vishwakarma also called support one of the best parts, saying it felt like one team across both companies, not two separate relationships.